**Is there a pass/fail signal I can script against to confirm the thinking check is on? Exit code, ideally.**

Yes. The Claude API skill's preserved-thinking migration workflow includes `drop_block_probe.py`, and its `--self-test` flag exists for this purpose:

```
python3 <skill-base-dir>/shared/preserved-thinking-migration/drop_block_probe.py --self-test
```

It sends three requests as proof that the check is running and exits non-zero when the check is not active. The check in question is preserved thinking: on models such as Claude Fable 5.2 and Claude Mythos 5.2, the API verifies that a replayed `thinking` block's `signature` still matches the `system` prompt, `tools` and earlier messages you sent. The probe needs credentials only in its live modes and does not print them.